To prevent context contamination in Claude Code, a developer can avoid dragging the entire context history from one stage of work to the next. The method is to open a fresh session at every major phase and carry over just the distilled conclusions, so that research, planning and implementation each get their own prompts and steps. Anthropic listed this among YC founders' best practices on November 17, 2025, on the advice of Jack Stettner, CTO of Ambral.